The `/ai-governance-legal:customize` skill, in Anthropic's claude-for-legal repository, accepts either a section name from the AI governance practice profile or a description of the change the user wants. Its argument hint reads:

```
argument-hint: "[section name, or describe what you want to change]"
```

The skill's description says to use it when the user says "change my [thing]", "update my profile", "edit my config", "tune my playbook", or "customize".